**Q:** I'm about to take the last quiz in AI Fluency for pK–12 Educators on Claude Academy, and my principal would like to see that I completed the course. Do I get anything I can show her, or should I just screenshot my score?

**A:** You get a completion badge. After you pass the final quiz of AI Fluency for pK–12 Educators, which takes a score of 80% or higher, the badge is added to your account. From your account you can view it and share a verifiable link, which you can send to your principal. The badge comes once you pass, so the passing score on the 8-question quiz has to come first.